Async tools in the Claude Messages API let one call receive several results, but that doesn't extend to a call that returns `tool_reference` blocks. Such a call takes one result and no more. Putting the blocks in a result marked `status: "running"`, or in a late result sent after an earlier one for that call, fails even when nothing else is in `content`. First results, progress updates and call-ending late results each have a separate repair. The API reports the problem before it calls Claude, as the 400 error ``a `tool_result` that holds a `tool_reference` block``.